The Accounting Email Listener, a Python Gmail script in the email-agent demo of anthropics/claude-agent-sdk-demos, prints real-time feedback to the console. Each check reports how many accounting-related emails were found, lists every labeled email with its subject and sender, and announces the next check:

```
[2024-10-29 14:30:00] Checking for accounting emails...
  Found 3 new accounting-related email(s)
  ✓ Labeled: Invoice #12345 - October 2024... from accounting@company.com
  ✓ Labeled: Payment Receipt - Transaction... from payments@service.com
  ✓ Labeled: Monthly Budget Report... from finance@organization.com
  Successfully labeled 3 email(s) as 'finance'

Next check in 5 minutes...
```

Pressing `Ctrl+C` stops it gracefully and shows the total emails processed.